Which prompts are used, which providers answer them, which tests are applied, and what output is produced are all defined in one file in the summarization evaluation of Anthropic's claude-cookbooks repository. Its output section sets where results go and in what format, and Promptfoo can handle a variety of formats. Together the four sections (prompts, providers, tests, output) make up `promptfooconfig.yaml`, the file at the heart of the setup.